**Q: Rate lookup order in quote-build (Claude for Manufacturing)?**

The quote-build skill resolves each labor, burden or margin rate in the order set by the "Resolving a rate" section of the plugin's `shared/secret-config.md`:

1. The `MFG_*` variable, if it is set.
2. A confirmed rate in the plant profile.
3. A placeholder in the plant profile.
4. Nothing.

A set variable therefore takes precedence over a confirmed profile rate, and a confirmed rate takes precedence over a placeholder, which is a value recorded at onboarding with its assumption because the person answering did not know. When the search ends at nothing, the cost line that needs the rate is blocked.